The `workflow_run.*` events in Claude Managed Agents (beta) report on workflow runs. They arrive on a session's event stream when that session's agent has dynamic workflows turned on. Seven types make up the family: `workflow_run.created`, `workflow_run.status_running`, `workflow_run.status_idle`, `workflow_run.status_ended`, `workflow_run.error`, `workflow_run.phase_started` and `workflow_run.phase_ended`. Every one of them includes the field `workflow_run_id`. The Java SDK spells that field `workflowRunId`, the PHP SDK uses `workflowRunID`, and the C# and Go SDKs use `WorkflowRunID`.